**Checking for the unified HIPAA configuration in Claude Code**

The unified HIPAA configuration changes how domains are allowed for Claude Code cloud sessions, and the environment dialog shows whether it's applied. Open the dialog for **Default** or another personal environment, meaning an Anthropic-hosted environment that belongs to one person, and select **Network access**. The configuration is applied if you see "Your organization's policy sets which domains cloud sessions can reach."